A manufacturing engineer has seen software report a toolpath as valid while it cut the wrong area, and she wonders whether a quoted machining time had its cut verified. The Toolpath check column on the internal sheet of the quote-build skill (Claude for Manufacturing plugin) tells her, one operation at a time.

The column applies to the CAM path only, the method that generates toolpaths in Fusion and reads machining time from them. For those operations it shows the result of the check. The skill reads the toolpath points and compares them with the operation's intent, because `isToolpathValid` is necessary but not sufficient, and a failed operation is not timed.

Where the time came from the feature path, which computes cut time per feature from cutting data, the column reads *"not run — feature path"*.